**Q: I'm looking over the Roam Research connector for Claude. Which tools does it expose for fetching, searching and querying?**

Ten of the tools listed for the Roam Research connector have names that point to retrieval or lookup. Five begin with "get": `get_page`, `get_block`, `get_backlinks`, `get_comments` and `get_graph_guidelines`. One is named `list_graphs`. Two carry the word search, `search` and `search_templates`, and two carry the word query, `roam_query` and `datalog_query`. These names line up with the connector's described abilities, which include reading and searching pages, blocks, daily notes, comments and backlinks, and running structured and Datalog queries across a graph.